Earlier parts of a long Claude conversation remain available for Claude to refer to, even after those messages have been summarized. The complete chat history is kept. This holds for users on paid plans who have code execution enabled, where Claude handles conversations nearing their context limits through automatic summarization of earlier messages.